**Lab exercise: a unit converter run by the Anthropic Python SDK's tool runner**

Goal: offer `claude-opus-5-6` a Python function as a tool (a function that the model can ask to have called) without writing a schema or a dispatch loop by hand.

```python
import json
from anthropic import Anthropic, beta_tool

client = Anthropic()


@beta_tool
def km_to_miles(km: str) -> str:
    """Convert a distance from kilometers to miles.

    Args:
        km: The distance in kilometers, for example, 42.195
    Returns:
        A JSON-encoded string with the distance in miles.
    """
    return json.dumps({"miles": round(float(km) * 0.621371, 2)})


runner = client.beta.messages.tool_runner(
    max_tokens=1024,
    model="claude-opus-5-6",
    tools=[km_to_miles],
    messages=[{"role": "user", "content": "How many miles is a 42.195 km race?"}],
)
for message in runner:
    print(message)
```

Step 1. Find the schema. None is written out, because `@beta_tool` generates it from the function's signature and docstring. The function copies the layout of Anthropic's `get_weather(location: str) -> str` example: typed signature, `Args:` and `Returns:` sections, and a `json.dumps(...)` string as the return value.

Step 2. Read the path of the runner. It is `client.beta.messages.tool_runner`, in the beta namespace. Its arguments here are `max_tokens`, `model`, `messages` and `tools`, and the decorated function goes into the `tools` list as it is.

Step 3. Count the printed messages. Each pass through `for message in runner:` corresponds to one API request. If a response contains a call to `km_to_miles`, the runner executes the function and hands its result to the model in the following iteration, so your loop body contains no code to invoke the tool.

Going further: a converter is a function of your own. For the browser use tool or the computer use tool, the Python SDK provides a different route, the SDK toolsets.